**When a report covers both projects and loose chats, which tag value does a given piece of usage get charged to?**

Location decides it. In a Usage and Cost Analytics API report that includes chat and session tags (in beta for eligible Claude Enterprise organizations), usage inside a claude.ai project counts toward the value of the project's tag. Usage outside any project counts toward the value set on its own chat or session, where a session means a Claude Code or Cowork session.

So for a tag key like `cost_code`, work in a project tagged `CC-4410` lands under `CC-4410` through the project, while a standalone chat lands there because the chat itself carries that value.